Deleting a resource from a Managed Agents session through the Claude API (beta) needs two identifiers: one for the session and one for the resource. Both travel in the URL path as strings. The session's ID follows `/v1/sessions/` and the resource's ID follows `/resources/`, as in `https://api.anthropic.com/v1/sessions/$SESSION_ID/resources/$RESOURCE_ID`. In the Delete Session Resource endpoint, these path parameters are named `session_id` and `resource_id`.